**My agent reads huge files, then gets a one-turn nudge. Once the nudge expires, does Claude have to process those files again?**

Not if the breakpoint sits on the last block of the user turn just before the nudge. With turn-scoped system messages in the Claude Messages API (beta header `mid-conversation-system-clear-at-2026-08-21`), it looks like this:

```json
[
  {
    "role": "user",
    "content": [
      {
        "type": "tool_result",
        "tool_use_id": "toolu_01",
        "content": "...",
        "cache_control": { "type": "ephemeral" }
      }
    ]
  },
  {
    "role": "system",
    "clear_at": "next_user_message",
    "content": "Summarize before editing."
  }
]
```

When the next user message arrives and clears the nudge, that breakpoint still matches, as does any earlier one. With the breakpoint on that turn, the only content reprocessed is the one assistant turn between the cleared message and the new user message.